Three bids are due this month, and the proposal manager running them cannot say offhand which questions still have no answer. She is already in a conversation with Claude and would rather not switch windows to find out.

With the AutoRFP.ai connector added to Claude, she can ask in that same conversation. According to its Claude marketplace listing, a user can ask what's outstanding across current RFP projects, list the questions still waiting on answers, and search every record in the content library without leaving the conversation. She might first ask what is outstanding across her projects, then request the unanswered questions, then search the library for matching records. This works because the connector brings live AutoRFP.ai projects and the AI library into Claude. It requires an AutoRFP.ai account.